**EDR sensor in the Claude Desktop sandbox (beta)**

An endpoint detection and response (EDR) sensor from an approved vendor can run inside the Claude Desktop sandbox virtual machine for a Claude for Government agency. The capability is in beta and requires Claude Desktop 6.6395.1 or later on macOS or Windows. Two cautions apply. The sensor can send prompts, files, and Claude's responses to the EDR vendor, and the Allowed network hosts setting doesn't limit the sensor's traffic.